Getting output that conforms to a given schema is a major use of sampling in the Model Context Protocol (MCP), the feature through which a server obtains model output from the client. A common trick supplies exactly one tool and forces a call to it, so the call's inputs follow that tool's input schema. The limit is that tool inputs have to be an object with properties, which means naming the output. SEP-1577 (created 2025-09-30) made the trick possible in MCP sampling and identified it as the `tool_choice: "required"` workaround.